**What each remedy for slow tasks is paid in**

No control on slow Claude API tasks is free, and the controls charge in different currencies. Comparing three of them shows what to watch after a change.

*Hedged requests are paid in duplicate work.* A hedge launches a second attempt once the first has run to a chosen deadline, and the application keeps whichever attempt completes first. Every task still running at that deadline pays for the second attempt, so the added cost rises with the fraction of tasks that get that far. Cancelling the slower attempt trims the bill. Because the work may happen twice, hedging is restricted to operations that are safe to run twice.

*A low `max_tokens` is paid in missing answers.* This parameter caps one response, and the API enforces it without the model seeing it. With thinking on, thinking and tool calls draw on the same cap as the text does, so a small value can end the request before any answer has been written. Some latency advice presents `max_tokens` as an output limit. Treat it only as a backstop, set above what healthy responses need.

*A mishandled task budget is paid in scope or in cache hits.* A task budget is one token allowance shared across all requests in an agent loop, and the model sees it count down. Set too tight, it can lead the model to stop early or to scale the task down. Altered while the task is under way, it invalidates the prompt cache.

For either limit, first count how many recorded tasks the proposed value would have ended and how many of those were answered correctly, then check quality on the eval.